Yuki maintains a help-desk bot for a bicycle shop. It is a Python client for Model Context Protocol (MCP) servers that saves every answer from Claude into its history. After one turn came back with no content at all, the customer's next message produced an API error.

Anthropic's Messages API rejects an empty assistant message, and Yuki's history now contained one. The Python "Build an MCP client" tutorial (MCP Python SDK 2.4.0 or higher) guards against this. It checks `stop_reason`, the reason Claude stopped, and handles `refusal` and `max_tokens` first. For any remaining value other than `tool_use`, usually `end_turn`, it treats the reply as complete and stores it only when `response.content` is non-empty:

```python
if response.stop_reason != "tool_use":
    if response.content:
        self.messages.append({"role": "assistant", "content": response.content})
    break
```